**How to assemble slides from layouts and placeholders with Anthropic's pptx skill**

These steps follow the pptx skill (anthropics/skills on GitHub) for generating a deck with `pptxgenjs`. A *layout* is the frame a slide sits on, and a *placeholder* is a named region in that frame.

**1. Define one layout per slide frame.** Call `defineSlideMaster()` once each for title, section divider, title only, chart + commentary, and table. Footer text, the logo and `slideNumber` belong on the layout and never on an individual slide. Each placeholder carries its position, size, weight and `color`. Chart, image and table placeholders need a `color` as well; without one, prompt text and arrays of runs come out hard-coded `000000`.

**2. Open each section just before its first slide, then fill by name.**

```js
pres.addSection({ title })
const slide = pres.addSlide({ masterName, sectionTitle })
slide.addText("…", { placeholder: "title" })
```

Pass `sectionTitle` on every `addSlide`, because a slide without it lands in a stray "Default-N" section. Declaring all sections up front sends a table's auto-paged continuation slides to such a section too. Give the placeholder text no position, size or color.

**3. Check spelling.** A misspelt `placeholder` silently yields a stray text box at 0,0, and a misspelt `masterName` silently yields the blank layout.

**4. Size images yourself.** Only `title`, `body` and `chart` placeholders fill by name alone. `addImage({ placeholder })` takes x and y but not the size, so the picture is 1" × 1" unless you pass `w` and `h`.

**5. Write the file, then apply the theme.** `THEME` is the object holding the deck's name, fonts and hex colors.

```js
await pres.writeFile({ fileName: "deck.pptx" })
await applyTheme("deck.pptx", THEME)
```

This call is needed because pptxgenjs cannot write theme colors; before it, scheme colors show Office's stock palette. It throws without altering anything when a scheme color sits in a hex-only option.